**New to this: once my agent kicks off a workflow run, what can my code actually see?**

Your code sees the run's events. In Claude Managed Agents (beta), the workflow itself isn't shown to the client, and neither are the agent's calls that start and manage runs. What you follow is the `workflow_run.*` family, such as `workflow_run.created`, `workflow_run.status_running`, `workflow_run.phase_started` and `workflow_run.status_ended`. The `workflow_run_id` field, which starts with `wrun_`, identifies the run.

There are two ways to read these events: they appear on the primary thread's stream, and listing the session's events returns them as well. They have no webhooks, so your client has to read the stream or list events. Keep tracking a run until `workflow_run.status_ended` arrives, even after a `workflow_run.error`.